**Editor's corrections to a draft wiki article on Sign in with Claude**

A teammate drafted internal instructions for registering an OAuth app for signing in with Claude, which is in beta. Five lines needed fixing.

*Draft:* "Our dashboard runs entirely in the browser, so choose **Public client** as the Console suggests."
*Correction:* The Console does list browsers there, but the token endpoint lacks CORS support. Give the dashboard a back end and make it a confidential client. Public clients are for desktop, mobile, or CLI apps that have no server.

*Draft:* "Use the internal project code as the **App name**."
*Correction:* Users see this name when approving a sign-in, so enter the product's real name.

*Draft:* "Tick everything under **What the app can do**."
*Correction:* Select **Sign in with Claude for individuals** and nothing else. The client type goes in **Authentication mode**.

*Draft:* "Finish the form by clicking **Create**."
*Correction:* That ending belongs to public clients. A confidential client clicks **Continue**, then **Skip for now**, and configures its credential afterward on the app's **Client authentication** tab.

*Draft:* "Send the secret with HTTP Basic authentication, and look it up in the Console whenever you need it."
*Correction:* Both halves are wrong. HTTP Basic authentication isn't supported; the secret travels in the request body as `client_secret`, taking the place of `client_assertion_type` and `client_assertion`. After you click **Create client secret**, the Console shows the value a single time, so copy it then. Store it on the back end and never in source code.